Enterprise Frontier Safeguards (EFS) routing on Claude Platform depends on who holds the storage bucket for a customer. If the platform offering EFS holds the bucket, it sends that customer's requests through the workspace with EFS on. If the customer holds their own bucket, the requests go through the customer's linked workspace. In both cases the request carries the customer's user profile ID in the `anthropic-user-profile-id` header.